**Q: I run Claude Code on Amazon Bedrock in auto mode. I assumed Bedrock checks every action, subagents included. One of my subagents uses Sonnet 4.5. Is it covered?**

No. In auto mode, Claude Code by default has Amazon Bedrock check Claude's actions before they run, but it makes no such request for subagents running on Sonnet 4.5, Opus 4.1, or models older than those. Your Sonnet 4.5 subagent is working without the Bedrock checks.

The fix is to move that subagent to a newer model. Put the full model ID of something newer, Sonnet 5 for example, in the subagent's `model` field. If you pick Haiku 4.5 or Opus 4.5 instead, you also need Claude Code v2.1.341 or later for the checks to apply.